**Watching or stopping a background command in Claude Code for VS Code**

To see live output from work running in the background, or to reach Stop for it, users of the new look in VS Code were given one link on December 1, 2026. Each row named its command, and a monitor event displayed the line it had caught. The link was called Show output, and it shipped in Claude Code 2.1.334.